A paralegal doing a first pass on a services agreement stops at two clauses. One requires a party to cover the other's losses even when the other was careless. The second says secrets must be kept forever. She wonders whether either can fail depending on the governing law.

Both are on the list in the jurisdiction delta check, the part of the vendor-agreement-review skill (commercial-legal plugin, Anthropic's claude-for-legal repository) that compares a contract's governing law with common divergences in enforceability. On indemnification, the skill notes that some states void it for the indemnitee's own negligence, the indemnitee being the party who is covered. On confidentiality term, it notes that some jurisdictions limit "perpetual" confidentiality to a reasonable period.

Each note carries the tag `[jurisdiction — verify]`. Where the team's preferred position conflicts with the governing law, Claude is instructed to flag the conflict with the same tag.